**Where does an OpenTelemetry conversation ID go on a single `messages.create` call in Ruby? I tried to picture it next to `model:` and `max_tokens:`, but that feels off.**

Your instinct is right. In the Anthropic Ruby SDK, the conversation ID, a tracing identifier that you supply per request, travels in `request_options:`. Within that hash it sits under `open_telemetry:` as `conversation_id:`.

```ruby
message = client.messages.create(
  model: "claude-opus-5-6",
  max_tokens: 1024,
  messages: [{role: "user", content: "Hello, Claude"}],
  request_options: {open_telemetry: {conversation_id: "conv_42"}}
)
```

In this call `client` is an `Anthropic::Client`, the model is `claude-opus-5-6`, and the ID is the string `"conv_42"`. Because the value is part of the request's options, each `client.messages.create` call can pass its own.